**A dated record of events for each IP matter**

To keep a chronological record of a client matter, the ip-legal plugin in Anthropic's claude-for-legal repository maintains a log that is only ever added to, newest entry first. Its first entry, headed with a date and "Matter opened", states that intake was completed, gives the slug (the matter's short name) and the active status, and can hold initial context beyond what matter.md contains, such as "Opened in response to watch-service hit on `APEXLEAF` in class 25." The matter-workspace skill names this file `history.md`.